Priya runs a tutoring startup whose Python agent lives on short-lived servers, and she wants its conversation transcripts kept in the Postgres database her team already operates. She searches the installed `claude-agent-sdk` package for a ready-made connector and finds nothing to import.

The Claude Agent SDK for Python defines a `SessionStore` protocol for storing session transcripts, and its repository offers reference adapters for S3, Redis and Postgres in `examples/session_stores/`. They exist to validate the interface. They are not packaged with the SDK and are not maintained as production code.

Priya's route has three steps. She copies the Postgres adapter into her own project, installs the backend client herself (`asyncpg` in this case), and checks her copy with `run_session_store_conformance`, the conformance harness that ships in `claude_agent_sdk.testing`.